# Troubleshooting: Common Snags When Contributing to the MCP Transports Working Group

These entries cover problems that a contributor to the Model Context Protocol (MCP) Transports Working Group (WG) may meet.

**"I can't tell what the group is working on."** Look in the `modelcontextprotocol/transports-wg` repository on GitHub, where the current technical focus and proposal strategy are maintained. The group's outputs are transport proposals, SEPs (solutions presented to Core Maintainers), implementation evidence, and guidance.

**"The repository's mission statement seems to cover my topic, but the charter doesn't."** The charter prevails. The mission statement offers supporting context and has no power to expand the charter's boundaries.

**"My idea was called out of scope although it changes an SDK."** Touching an SDK is not enough. SDK APIs and implementation details that are unrelated to transports are excluded, as are domain-specific extensions and product or business concerns specific to one implementation.

**"My mTLS proposal drew in another group."** That is expected. Binding and envelope security requirements, such as Origin validation, TLS, mTLS, and certificate handling, are in scope but are coordinated with the Security IG. Credential carriage is coordinated with the Auth IG.

**"My SEP was closed by the Leads alone."** WG Leads may triage and close in-scope SEPs autonomously, provided that they document their rationale. They likewise decide proposal prioritization and meeting logistics and scheduling on their own. Technical design within scope is different, because it is decided by WG consensus.

**"I don't know who approves new members."** WG Member sponsors approve WG Members.